100M+ companies and 600M+ contacts are the coverage figures that the ZoomInfo plugin listing on claude.com gives for what it calls verified intelligence. Connecting Claude to that data is meant to let go-to-market (GTM) work run from a single prompt. The listing names the connection GTM AI and describes it as ZoomInfo's agent-native interface.